# Decision Guide: Inline Negotiation or `server/discover` in MCP

SEP-2575, a Model Context Protocol (MCP) proposal created on 2025-06-18 and now Final, makes the protocol stateless-first. It drops the initialization handshake, splits the handshake's functions into separate stateless components, and requires the previously negotiated metadata on each request. A client therefore has two ways to agree on a protocol version with a server. The proposal is a historical record of the accepted design, and the current MCP specification has the final word.

**Option A: negotiate inline.** Send the real request at once, naming the preferred version in the `MCP-Protocol-Version` header and in the `io.modelcontextprotocol/protocolVersion` field of `_meta`. A server that supports the version handles the request normally. One that does not returns an `UnsupportedProtocolVersionError` with a `supported` list, and the client chooses a version both sides support and tries again. This suits a client that expects its preferred version to be accepted, since no preliminary call is needed.

**Option B: ask first.** Call the `server/discover` RPC before sending anything else and read the server's supported versions. This suits a client that wants to know the versions before its first working request. The call is a MAY, so a client is free to skip it.

**When neither option is the answer.** If the question is how sessions are managed, SEP-2575 does not cover it. Its scope is limited to removing the handshake and supplying stateless alternatives for version negotiation, discovery and capabilities. Session management, at both the transport level and the application level, is handled in SEP-2322 and SEP-2567.